**Test plan: verifying a helper that builds session overrides**

The helper under test creates Claude Managed Agents (beta) sessions with the Python SDK, passing `agent` as an `agent_with_overrides` object that changes the configuration of one session. The create response is enough for the checks below, because its `agent` object is a snapshot of what the session runs with once overrides are applied. On Amazon Bedrock, most session samples need changes.

**Case 1: the override is visible in the response.**

```python
s = client.beta.sessions.create(
    agent={
        "type": "agent_with_overrides",
        "id": agent.id,
        "model": {"id": "claude-sonnet-5-6"},
        "system": None,
    },
    environment_id=environment.id,
)
assert s.agent.model.id == "claude-sonnet-5-6"
assert s.agent.id == agent.id
print(s.agent.system, s.agent.version)
```

Expected: `agent.model.id` holds the overriding model, and `agent.system` reflects the cleared prompt.

**Case 2: the base agent stays traceable.** The request above has no `version`, so the agent's latest version is the base. Expected: `agent.id` and `agent.version` in the response name that agent and version. Repeat with an explicit `version` and expect that version back.

**Case 3: a null model is refused.** Send `"model": None`. Expected: status 400 with `agent_model_required`, since every session needs a model. When the caller wants the agent's own model, the helper has to drop the key rather than send `None`.

**Case 4: effort is nested correctly.** When the caller asks for a particular effort level, the helper has to place `effort` inside the override's `model` object. Expected: the session runs at that level.

**Case 5: an unsupported effort level is refused.** Request a level that the chosen model does not support. Expected: status 400.